Claude model IDs are never reused for updated models. Anthropic leaves the weights and configuration behind an existing ID as they are and ships any updated version under an ID of its own, so adopting that version requires changing the ID in the request. Lifecycles are tracked per ID as well. A dated ID such as `claude-haiku-4-5-20251001` and a dateless ID such as `claude-sonnet-5` each have a distinct schedule for deprecation and retirement.